**`--features time`: the Cargo flag behind a batch polling pause**

`--features time` turns on Tokio's `time` feature when Tokio is added to a Rust project. A loop that polls Claude's Message Batches API through the Anthropic Rust SDK pauses between status checks with `tokio::time::sleep`, which uses that feature. Run the command before writing the wait:

```sh
cargo add tokio --features time
```

The pause itself is then written as:

```rust
tokio::time::sleep(std::time::Duration::from_secs(60)).await;
```